The `customize` skill of the Legal Builder Hub plugin, part of Anthropic's claude-for-legal repository, lists the user phrases that are meant to trigger it. They are "change my [thing]", "add a registry", "update my profile", "edit my config" and "customize". These appear in the skill's description field, which presents it as guided customization of an existing Builder Hub profile, covering items such as watched registries, update preferences and QA strictness.